Jonas is a product manager planning a tool that follows sales meetings as they happen. Before writing requirements, he wants to know which kinds of live meeting content his engineers could receive: only what people say, or also what they type and show?

The relevant product is Zoom Realtime Media Streams (RTMS). According to the RTMS quickstart in the Zoom plugin of Anthropic's knowledge-work-plugins repository, RTMS has 5 data types: audio, video, transcript, chat and screen share. For his tool, that list covers spoken sound, camera video, transcribed words, typed messages and shared screens.

The quickstart's `RTMSManager` sample shows how an app selects among them, combining types as a bitmask:

```javascript
// Use bitmask: AUDIO(1) | TRANSCRIPT(8) = 9
mediaTypes: RTMSManager.MEDIA.AUDIO | RTMSManager.MEDIA.TRANSCRIPT,
```

For details on all 5 types, the plugin has a reference file named `media-types.md`.